**`CLAUDE_CODE_WORKFLOW_MAX_CONCURRENT_AGENTS`**

`CLAUDE_CODE_WORKFLOW_MAX_CONCURRENT_AGENTS` changes how many agents a Claude Code dynamic workflow may run at the same time. It takes a value from 1 to 256 and needs Claude Code v2.1.269 or later. Left unset, the workflow runtime allows up to 16 concurrent agents, and it allows fewer when Claude Code has fewer CPUs to work with, which includes running in a CPU-limited container. The limit is there to bound local resource use.